A choice between archiving and deleting exists for only five resource types in Managed Agents (beta). Elsewhere there is one option or none: Agents and Session Threads are archive-only; Session Resources, Files, Skills and Memories are delete-only; and Memory Versions offer `redact` alone. The five that support both are Memory Stores, Credentials, Vaults, Sessions and Environments. The Go SDK capitalizes the method names, as in `client.Beta.Sessions.Archive` and `client.Beta.Sessions.Delete`.